The marketing lead of a small travel-booking company has set money aside to push the company's Claude integration higher in the list and to have Claude recommend it ahead of rivals. He asks his team to find out whom to pay.

No such placement is for sale. In the Connectors Directory, the catalog of MCP servers (connectors) for Claude products, ranking is based on usage, much as in other app stores. Claude also takes no payment for recommending any connected app: sponsored rankings, paid placements, and advertising don't exist there. A listing's position follows from how much the connector is used. The same point matters to a traveler who sees Claude suggest a booking app in chat, since that recommendation wasn't bought by the app's maker.